**Q: I'm writing the storage layer for Claude Fable 5.2 conversations. What rules apply to saving thinking blocks and loading them again later?**

There are two.

First, store each `thinking` block exactly as received and pass it back unchanged on every turn. That includes blocks that are empty, so don't let a cleanup step filter those out.

Second, keep track of which account produced each conversation. The API drops Claude Fable 5.2 thinking blocks that came from another account. A stored conversation therefore has to be replayed through the account that produced it, or through an account linked to that one. Sending it through an unrelated account means that the model continues without the earlier reasoning those blocks held.